Among version 4.x models, Claude Managed Agents (beta), Anthropic's pre-built agent harness, supports six:

- Opus: `claude-opus-4-8`, `claude-opus-4-7`, `claude-opus-4-6`, `claude-opus-4-5-20251101`
- Sonnet: `claude-sonnet-4-6`
- Haiku: `claude-haiku-4-5-20251001`

The model `claude-mythos-preview` is supported too. The model is one of the things you define when creating an agent, together with its system prompt, tools, MCP servers and skills.